**Comparing four Message Batch endpoints in the Claude API**

A Message Batch in the Claude API is a batch of Message creation requests sent together. Four endpoints for working with existing batches sit under the path `/v1/messages/batches`, and they differ in HTTP method, in whether they name a single batch, and in what they do.

| Endpoint | Method | Path | Effect |
|---|---|---|---|
| List Message Batches | `GET` | `/v1/messages/batches` | Lists all Message Batches within a Workspace, with the most recently created first |
| Cancel a Message Batch | `POST` | `/v1/messages/batches/{message_batch_id}/cancel` | Starts cancellation, which is possible any time before processing ends |
| Delete a Message Batch | `DELETE` | `/v1/messages/batches/{message_batch_id}` | Deletes the batch |
| Retrieve Message Batch results | `GET` | `/v1/messages/batches/{message_batch_id}/results` | Streams the results as a `.jsonl` file |

Listing is the only one of the four whose path has no `{message_batch_id}`, the placeholder for a particular batch's identifier. It covers the whole Workspace, and the newest batches come back ahead of older ones. The other three endpoints each act on one batch.

Both `GET` endpoints read information, though they return different things. The list call returns batches, while the results call streams what one batch produced in `.jsonl` form.

Canceling and deleting are separate operations with separate routes. A cancellation is a `POST` to a path ending in `/cancel`, and it carries a time condition: the batch's processing must not have ended yet. A deletion uses the `DELETE` method on the batch's own path, with no suffix after the identifier.